**The `setup` field of `BetaConnectorRequiresSetupErrorDetails`**

In the Claude Platform's beta Connectors API, `setup` names the input that a connector needs. It has six listed values:

- `url_choice` means a choice of URL.
- `organization_url` means an organization-specific URL.
- `oauth_client` means the organization's own OAuth client.
- `install_settings` means a choice of sign-in method or other install settings.
- `publisher_confirmation` means an owner's confirmation of the connector's unverified publisher.
- `owner_account` means a signed-in owner's account.

Values may be added. Any value means that an owner must enable the connector in claude.ai.

```json
{"error_code": "connector_requires_setup", "setup": "url_choice"}
```